# Worked Example: A Dependency Upgrade Agent on Claude Managed Agents

A team wants Claude to upgrade a library in a project, a job that takes many tool calls and may pause while an engineer reviews progress. They choose Claude Managed Agents, Anthropic's managed agent harness (in beta), and map each part of the job to what it provides.

**Reading the release notes.** Web search and fetch let Claude search the web and retrieve content from URLs. The team wants the agent to consult only the library's own sites, so they restrict these tools to an allowlist of domains. A blocklist is the other option, and either one is optional.

**Changing the code.** Inside the sandbox, Claude uses the file operation tools. It globs for source files, greps for the old function calls, reads each match, edits it, and writes a new file of migration notes.

**Checking the result.** With the Bash tool, Claude runs the build and test commands as shell commands in the same sandbox.

**Pausing for review.** The work happens in a session, which is a running agent instance. Sessions are long-running and resume cleanly after a pause, since the conversation history, sandbox state and outputs are stored server-side. The engineer can step away and pick the work up later.

**Cleaning up.** After the upgrade is accepted, the transcript remains, because transcripts persist until the developer deletes them. The team deletes the session through the API. They had also uploaded a file for the job, and they remove it with a separate deletion. Both deletions are possible at any time.